**Q: Filter skills by origin in the Anthropic Terraform provider. How?**

Use `find_one_by` on the `anthropic_beta_skill` data source, which reads a Skill. `find_one_by` is optional and has a single nested attribute, `source`, an optional string that filters skills by where they come from. When it is provided, only skills of the specified origin are returned. Two filter values are documented: `"custom"` returns only user-created skills, and `"anthropic"` returns only Anthropic-created skills.

```hcl
data "anthropic_beta_skill" "example" {
  find_one_by = {
    source = "custom"
  }
}
```

Changing the value to `"anthropic"` in this example would restrict the lookup to skills that Anthropic created.